**Q: We're moving a few Zoom Rooms to another location through the API. I already have `zoom_rooms:update:room:admin`, and location is just part of the profile, so that's the scope for it, correct?**

No, the location change has a scope of its own. According to the granular OAuth scopes reference in the partner-built Zoom plugin from Anthropic's knowledge-work-plugins repository, the Change a Zoom Room's location endpoint is listed with `zoom_rooms:update:room_location:admin` or `zoom_rooms:update:room_location:master`. The scope you hold, `zoom_rooms:update:room:admin`, is the one listed for a different endpoint, Update a Zoom Room profile. Both share the `update` action, but their resources differ: `room_location` for the move and `room` for the profile.